Claude Sonnet 5 returns a 400 error when a request gives a non-default value for any of these three sampling parameters:

```
temperature
top_p
top_k
```

The error is tied to values that differ from the defaults. Anthropic listed this restriction in its changelog among the points for developers migrating from Claude Sonnet 4.6, whose existing requests may set one of the three.